**Our research group and our design team both want usage stats. Do the science and design sections of the user analytics report the same things?**

They overlap only partly. In the Claude API's List User Activity response (`GET /v1/organizations/analytics/users`, for Claude Enterprise organizations with a `read:analytics` key), `science_metrics` has five fields and `design_metrics` has four:

```json
"science_metrics": {
  "delegation_count": 0,
  "distinct_session_count": 0,
  "message_count": 0,
  "remote_compute_job_count": 0,
  "skills_used_count": 0
},
"design_metrics": {
  "distinct_projects_created_count": 0,
  "distinct_projects_used_count": 0,
  "distinct_session_count": 0,
  "message_count": 0
}
```

Both objects include `distinct_session_count` and `message_count`. Of the two, only `science_metrics` has delegation, remote compute job and skills counts, and only `design_metrics` has counts of projects created and used.